**Adjust limit** or **Set limit** is the control beside an organization's **Monthly spend limit** in the Claude Console, under Spend limits at `platform.claude.com/spending/spend-limits`. Clicking it opens the editor, where a new value is entered. The result is a self-set limit that keeps Claude API costs below the monthly spend cap of the usage tier. The entered value cannot be higher than the current tier's cap.